**Q: Managed Agents ZDR and HIPAA status: which URLs does it cover, and what's the verdict on each?**

Three endpoints are listed as applicable for data handling in Claude Managed Agents (beta), and they share one verdict:

- `/v1/agents`
- `/v1/sessions`
- `/v1/environments`

None of them is eligible for HIPAA, a status that extends to every Managed Agents sub-feature, including outcomes (rubric-graded iteration toward a defined result). They are also not eligible for zero data retention (ZDR), with a single exception: self-hosted Managed Agents under Legacy ZDR is ZDR eligible. That exception concerns ZDR only. Bear in mind that sessions are stateful resources whose transcripts persist until you delete them.